Sealed Safety Data and Transcripts differ in who can read them. Under Enterprise Frontier Safeguards (EFS, in beta), Sealed Safety Data contains prompts, responses, and model reasoning, all encrypted in Anthropic's format. Owning the bucket that holds it gives your team no ability to read it. A Transcript is meant for your team: it is a readable copy of a prompt and its response.